On a developer's very first launch of Claude Code, no server-managed settings have reached the machine yet. An administrator who wants even that launch to wait for a fresh fetch of those settings, and to exit on failure, puts the instruction in an MDM profile or in the managed settings file. This works even if that source ranks below another one, because Claude Code accepts a `true` for `forceRemoteSettingsRefresh` from any managed source under admin control.

```json managed-settings.json
{
  "forceRemoteSettingsRefresh": true
}
```